**Sixty scores, twenty-five slots**

An orchestra's music library holds sixty scores that need part lists, and the librarian's developer pictures one helper agent per score, all in a single session.

Claude Managed Agents (beta) allows at most 25 child threads per session, a thread being the isolated event stream each delegated agent runs in. Idle threads count toward the 25 until they are archived, which the Python SDK does with this call:

```python
client.beta.sessions.threads.archive(thread_id, session_id=session_id)
```

Two kinds of thread are exempt: those of an advisor that the agent consults mid-turn, and those of a dynamic workflow run, which the agent starts for work with many pieces. A run fits sixty scores better and has limits of its own. Today 64 threads can work at once in one run, a number the API doesn't promise. A run may have 1,000 threads over its life, though this is not a hard ceiling.